**Q: I write Ruby and only have an OAuth token, no Admin API key. Can I still call Claude's Admin API from the SDK, or am I stuck with curl?**

You can use the SDK, provided the token is an `org:admin` OAuth token. On August 26, 2026, the Admin API was added to the Ruby SDK under `client.beta.organization`, and likewise to the Python, TypeScript, C#, Go, Java, and PHP SDKs and the `ant` CLI.

These tools read credentials from one of two environment variables. An `org:admin` OAuth token goes in `ANTHROPIC_AUTH_TOKEN`, and an Admin API key goes in `ANTHROPIC_API_KEY`.

Some calls still needed curl after that release: usage and cost reports, and the Claude Enterprise user-management and analytics endpoints.